While tidying a mobile app repository, Fatima finds two files that seem to define the same Claude Code shortcut. A colleague keeps editing the first one and complains that `/changelog` never reflects his edits.

```text
.claude/commands/changelog.md
.claude/skills/changelog/SKILL.md
```

The first is a command file, the older format: a single Markdown file in `.claude/commands/`. Such files still work. The second is a skill, a folder built around `SKILL.md`. When a skill and a file in `.claude/commands/` share a name, Claude Code runs the skill, so `/changelog` follows `SKILL.md` and not the file her colleague edits.

Fatima moves his changes into `.claude/skills/changelog/SKILL.md`. Skills are the preferred format for new work in Claude Code, since they also support supporting files such as scripts.